To see from a Terraform configuration where an Anthropic organization's OpenTelemetry spans are sent, you read the destination that receives them. A destination describes an OTLP/HTTP endpoint along with the request headers attached to each delivery, the contents of the exported spans and the workspaces covered. Anthropic's Terraform provider, `anthropics/anthropic`, which is beta pre-release software in public beta, exposes this through its data source named `anthropic_telemetry_destination`.